Is the analytics connector granted at the organization level, or only in a few places? A developer at an esports league tries to settle that by searching the output below for an organization-wide entry, and finds none.

```python
client = anthropic.Anthropic()

targets = client.beta.organization.claude_tag.bundles.targets.list(
    "capp_011CZkZjLP1cWxj5EtMmdgbq"
)

for target in targets:
    print(f"{target.id}: {target.type}")
```

This Python SDK call belongs to the Claude Tag API, a beta for Claude Enterprise organizations only. It lists the targets of a Claude Tag Bundle, which is a named set of access such as connectors and repositories. Targets are attachments to channels and workspaces, with the types `slack_channel` and `slack_workspace`. An attachment to the Slack defaults, the organization-wide values set in claude.ai, isn't shown, so the empty search result decides nothing. The developer opens claude.ai to see whether the Bundle is attached to the Slack defaults.